# How to open Chrome DevTools inside Claude Desktop

Claude Desktop lets you use Chrome's developer tools (DevTools) within the app. They help when you are debugging a Model Context Protocol (MCP) integration and suspect a client-side error, meaning one that occurs in the app and not in your server. The steps below cover macOS and Windows.

## Step 1: Create the settings file

Access is controlled by a file named `developer_settings.json`, in which `allowDevTools` must be set to true.

On macOS:

```bash
echo '{"allowDevTools": true}' > ~/Library/Application\ Support/Claude/developer_settings.json
```

On Windows, in PowerShell:

```powershell
'{"allowDevTools": true}' | Set-Content "$env:AppData\Claude\developer_settings.json"
```

## Step 2: Press the shortcut

With the setting in place, press `Command-Option-I` on macOS or `Ctrl+Alt+I` on Windows.

## Step 3: Expect two windows

Two DevTools windows open, and this is the normal result. One belongs to the main content window, and the other belongs to the app title bar window.

## Step 4: Choose a panel

- The **Console** panel is where you inspect client-side errors.
- The **Network** panel is where you inspect message payloads and connection timing.

If you want to read an error raised on the client, start in Console. When the question is what a message contained or how long a connection took, switch to Network.